**Decision guide: choosing an event pattern for a Zoom integration**

The Zoom plugin for Claude (a partner-built plugin in anthropics/knowledge-work-plugins) has a guide, "Retrieve Meeting Details and Subscribe to Events", that matches integration needs to patterns and skills. An arrow between two skill names means the first is chained into the second. The questions below follow its recommendations.

**Is the work backend processing of meeting lifecycle events?** Attendance tracking, post-meeting workflows, automating recording downloads and standard event-driven architectures all point to the REST API + webhooks pattern, which delivers server-side events over HTTP.

**Do events need low latency, with no exposed endpoint?** Choose Pattern 2, server-side WebSockets, built with `zoom-rest-api` → `zoom-websockets`.

**Must an interface update in real time, or react to participants inside the meeting?** Pattern 3 covers this with client-side SDK events. Its skill chain is `zoom-rest-api` → `zoom-meeting-sdk`.

**Will a bot transcribe, record or run AI analysis?** Those jobs belong to Pattern 4, real-time media events, which pairs `zoom-rest-api` → `rtms`.

**Is the data historical, or processed in batches?** Pattern 5 polls the Reports API. No second skill is involved, and `zoom-rest-api` is used alone.

Recording appears under two answers, so the kind of recording task matters. Automating the download of recordings is listed under webhooks, while recording as a bot-based task is listed under real-time media events.